`claude-sonnet-5-6` is the model ID that selects Claude Sonnet 5.6. It works unchanged on the Claude API, Claude Platform on AWS, Microsoft Foundry, and Claude Models on Google Cloud, in both the Anthropic managed and Google managed variants. The ID is fixed: it carries no date suffix and has no separate alias. This Python SDK request to the Messages API passes it in `model`:

```python
client = anthropic.Anthropic()

response = client.messages.create(
    model="claude-sonnet-5-6",
    max_tokens=4096,
    messages=[{"role": "user", "content": "Summarize the plot of Hamlet"}],
)
```